**Is archiving a vault just another name for deleting it? I figured Managed Agents had one endpoint for retiring these.**

They are two separate operations, each with its own endpoint. For a vault in Claude Managed Agents (beta), the resource that stores credentials Anthropic manages for you, the calls are:

```
DELETE /v1/vaults/{vault_id}
POST   /v1/vaults/{vault_id}/archive
```

DeleteVault uses the DELETE method on the vault's path. ArchiveVault uses POST and adds an `/archive` suffix. The SDKs keep the same split: Python and TypeScript have `client.beta.vaults.delete` and `client.beta.vaults.archive`, and Go has `client.Beta.Vaults.Delete` and `client.Beta.Vaults.Archive`. On raw HTTP, both requests carry the `anthropic-beta: managed-agents-2026-04-01` header.